Hana coordinates projects for a construction firm and lives in her issue tracker. She added the package for that product to Claude, expecting it to reach her tickets right away, and now wonders whether she skipped a step.

What she added is a plugin. When a Claude plugin exists for a product you use, it bundles that product's connector with the skills that use it. The connector is the connection that lets Claude read from and act in the service, and the skills are written instructions that Claude loads when a task calls for them.

The setup has a second step after adding the plugin: signing in to its connector. Hana does that from the plugin's page. Plugins themselves are added in claude.ai or the Claude desktop app from **Customize** in the sidebar, or **Plugins** if the sidebar shows that instead.